**A plant nursery's listings and a freelancer's ledger**

One contractor looks after two clients. For a plant nursery, Claude turns rows of stock data into the short text that shoppers read while browsing. For a bookkeeping app, a freelancer submits a transaction and Claude assigns it one entry from the app's own list, such as "Supplies." Both clients ask how their product is classified.

Claude Platform distinguishes promptable from non-promptable offerings by what end customers can do, and both products are typical non-promptable examples for the same reason: fixed output. With product descriptions, end customers browse a catalog and get descriptions written from the developer's product data. With expense categorization, end customers submit a transaction and get a category from the developer's list. The contractor reports both as non-promptable, provided each product really works this way for its end customers.